Under the `auto` policy of Claude Managed Agents (beta), the server examines each tool call and allows it, denies it, or pauses it for approval. It fits long runs in which a person cannot approve every call. Combine it with four other controls: limited networking, a key with narrow permissions, a budget, and an alert on idle sessions. Because `auto` is not a human checkpoint, any tool whose calls a person must review before execution needs `always_ask`.